`Your organization's settings need an update` is a Claude Code message saying that the request was refused, the claude.ai login wasn't sent, and an administrator needs to fix the API key helper configuration. You can help by reporting which managed sources your machine has. Run `/status` at the Claude Code prompt and copy the `Setting sources` line. If a `Skipped sources` or `Partly applied sources` line appears in the output, copy that too.